Is a duplicate tunnel possible if `tunnel.id` was left empty at install and the release is later upgraded? With programmatic access on Anthropic's Helm chart for MCP tunnels (Claude Platform research preview), the answer is no. An upgrade or a token rotation that re-runs the setup component, the chart's credential-provisioning step, stays on the original tunnel. The ID it reuses is the one recorded at install time in the `mcp-tunnel` Secret.